`openssl x509 -req` signs the proxy's certificate in the MCP tunnels quickstart for Claude Platform (research preview). Its input is a certificate signing request (CSR) made by `openssl req`, and it signs with the developer's certificate authority files. On macOS and Linux the sequence is:

```bash
openssl req -newkey rsa:2048 -nodes \
  -keyout data/tls.key -out /tmp/server.csr \
  -subj "/CN=${TUNNEL_DOMAIN}"
openssl x509 -req -in /tmp/server.csr \
  -CA data/ca.crt -CAkey data/ca.key -CAcreateserial \
  -out data/tls.crt -days 90 -extfile data/tls.ext

chmod 644 data/tls.key
```

The Windows PowerShell variant puts the CSR at `data/server.csr` and omits `chmod`.